A retail analytics chatbot runs on Claude Models on Google Cloud (Google managed). When an analyst switches from the European to the Canadian store view, the developer pastes "OPERATOR NOTE: report in Canadian dollars" into the user's text, and would prefer a real operator instruction.

A mid-conversation system message is that instruction. In the Messages API, append an entry with `role: "system"` to `messages` directly after the user turn. It is applied as a system instruction rather than ordinary user text, and the cached prefix is preserved.

On the Google managed platform it works with Claude Fable 5.2, Claude Mythos 5.2, Claude Fable 5.1, Claude Mythos 5.1, Claude Fable 5, Claude Mythos 5, Claude Opus 5.6, Claude Opus 5.5, Claude Opus 5, Claude Opus 4.8, Claude Sonnet 5.6, Claude Sonnet 5.5 and Claude Haiku 5.5. Any of those thirteen models lets the developer drop the pasted note.